**What to have ready before pointing Claude Code at a gateway**

Developers need an HTTPS address that the gateway answers directly, with no redirect in between, and the gateway behind it has to run on your infrastructure and route Claude model names to your provider. The gateway in turn needs a credential for that provider so it can forward requests. Finally, settings files have to reach each developer's machine through something like MDM or configuration management. An administrator who has the gateway, the provider credential and the delivery method has met the three prerequisites of an LLM gateway rollout for Claude Code.